**A small uncached count is normal when caching works well**

When prompt caching on the Claude API is used effectively, much of a prompt is handled through the cache, and the count of tokens past the last cache breakpoint typically ends up far below the total input. That count is `input_tokens`. Anyone analyzing spending or rate limits should therefore look at it beside the two cache fields, `cache_creation_input_tokens` for tokens written to the cache and `cache_read_input_tokens` for tokens retrieved from it.